A small team builds an inventory chatbot for bicycle shops on the Claude API. The lead developer already works in Claude Code every day. Shop owners say the bot feels sluggish, and she has started sketching a home-made script that wraps each API call in a timer. She wonders whether a ready-made command exists.

The Claude API skill provides one. It is a command that she runs in Claude Code:

```
/claude-api latency-optimize
```

The command deals with latency, the time a model takes to process a prompt and generate an output. It measures where her application waits for the Claude API, which is the job her timer script was meant to do. It also tests changes that shorten the wait without lowering output quality. The Claude API skill is described at https://platform.claude.com/docs/en/agents-and-tools/agent-skills/claude-api-skill.